A data analyst on a fresh laptop wants to run Anthropic's agent-building notebooks and is unsure which tools to install first, and whether a global command-line package is really necessary.

For the Claude Agent SDK recipes in the claude-cookbooks repository (directory `claude_agent_sdk`), the first setup step covers three things, for anyone who doesn't already have them: uv, Node and the Claude Code CLI. uv is installed with a shell script, and the CLI with npm:

```
curl -LsSf https://astral.sh/uv/install.sh | sh
npm install -g @anthropic-ai/claude-code
```

She can usually skip the second command. The `claude-agent-sdk` package already bundles the CLI, so the npm step is optional. The exception is a notebook that lists the separate CLI install in its own prerequisites; before running such a notebook, she should install `@anthropic-ai/claude-code` with npm.